For a stdio MCP server supplied by a Claude Code plugin, a user inspecting the server can read its environment variable names but not their values, and the server's command and arguments are concealed as well. This hiding arrived in Claude Code 2.1.285 and applies to the output of the following command:

```bash
claude mcp get
```